**The `action` field in URL elicitation responses (MCP SEP-1036)**

`action` is the result field a client returns for a URL mode elicitation, and it takes `"accept"`, `"decline"` or `"cancel"`, the same three values as form elicitation.

```json
{
  "jsonrpc": "2.0",
  "id": 3,
  "result": {
    "action": "accept"
  }
}
```

An `"accept"` signals only the user's consent to the interaction. The interaction itself runs out of band, outside the client, which stays unaware of the outcome unless the server sends a completion notification. These rules come from Model Context Protocol proposal SEP-1036 (created 2025-07-22), a Final proposal preserved as a historical record.